**Q: If the Tool Annotations group agrees on a new hint, it becomes part of the MCP spec, right?**

No. The MCP Tool Annotations Interest Group has no authority to make binding changes to the Model Context Protocol specification, and its charter places such changes out of scope. What the group produces is recommendations, written for Working Groups or for SEP authors. The specification itself is changed through the SEP process, in which a change is put forward as a proposal called an SEP. Agreement inside the Interest Group can therefore inform a proposal on tool annotations, but the new hint enters MCP only by way of that process.